A technical writer named Owen is tidying the folder layout for his team's agent skills. While studying an existing plugin as a model, he finds a troubleshooting checklist for Zoom's media ingestion and wonders whether every skill has to ship a file like it.

It does not. The RTMS 5-Minute Preflight Runbook, in the partner-built Zoom plugin of anthropics/knowledge-work-plugins, answers this in a note near its top. The standard entrypoint for an agent skill is `SKILL.md`, and `SKILL.md` also serves as a navigation convention for larger skill docs. The runbook, stored as `skills/rtms/RUNBOOK.md`, calls itself an operational convention that is recommended, "not a required skill file."

Owen can therefore treat `SKILL.md` as the entrypoint that each skill is built around, and regard a runbook as a recommended addition.